After a training week at a marketing agency, Noor, who ran the workshops, wants to report how many colleagues actually added the plugin she demonstrated. Her show-of-hands tally is unreliable.

The Claude API's beta Get Plugin Usage endpoint, `GET /v1/organizations/analytics/plugins`, gives her `install_count`. It counts people: on a single day it is the number of distinct users who installed the plugin that day. For the whole week she sends `starting_date` (inclusive) and `ending_date` (exclusive), and the value is recomputed as an exact distinct count over that window, never as a sum of per-day values. The field is a number or null, so her report should allow for a missing value. Her key needs the `read:analytics` scope.

```bash
curl "https://api.anthropic.com/v1/organizations/analytics/plugins?starting_date=2026-05-04&ending_date=2026-05-11" \
    -H 'anthropic-version: 2026-10-21' \
    -H "Authorization: Bearer $ANTHROPIC_API_KEY"
```